**I'm worried about the write premium. As my agent's transcript grows, does each Claude request get more expensive to cache?**

The write cost tracks the size of the last turn, not the size of the transcript. The Claude API bills a prompt cache write only for the portion beyond the highest cache hit, that is, past the furthest point in the prompt that was served from the cache.

In a steady multi-turn loop, each request should therefore read everything accumulated so far and write only what the latest turn added. The premium of about 1.25× applies to that small delta. You can confirm it in `usage`: `cache_read_input_tokens` grows with the history, while `cache_creation_input_tokens` stays near the previous assistant output plus the new input. Writes near the full conversation size on every request indicate a problem.